On Linux and WSL, opening a Claude Code background session (a conversation running with no terminal attached) used to hang at `opening… · esc to cancel` if its terminal host process had died. Version 2.1.247 made these sessions fail in seconds and state why. A silent open stopped after roughly ten seconds and offered a restart, and pressing `Enter` on the row in agent view, the research-preview `claude agents` screen, brought the session back with its conversation. The release also ended the error-free wait in `claude attach <id>`, which instead printed the cause and exited.